**Our shared client attaches the `fine-grained-tool-streaming-2025-05-14` beta header to everything. Harmless, right?**

Not for every request. The Claude API rejects any request that combines this header with a computer use toolset entry or a browser use toolset entry, so a blanket header will break those calls.

The header's job was to turn on fine-grained tool streaming, which delivers tool input as Claude writes it, with no buffering or JSON validation. A per-tool field, `eager_input_streaming`, now replaces it. Take the header out, then set `eager_input_streaming` to `true` on whichever user-defined tools need their input streamed that way. Those tools keep fine-grained streaming in the same request as the toolset entry.